**Tracing a feature or admin level back to its role**

To learn which custom role switched on a feature for a Claude Enterprise member, look for the label "Granted by [role name]" shown with that feature. To learn whether the member ends up with Can manage, Can view, or No access in an admin area, and which role is responsible, check that area's effective level. The label is on the Capabilities tab and the level is on the Permissions tab, both inside the "View effective role" modal, where the member's assigned roles also appear.